Before any spread is computed, a relative value analysis in the LSEG Financial Analytics Plugin collects a set of pricing figures for each bond: clean/dirty price, yield, duration, convexity, DV01 and the bond's currency. A benchmark bond also gets priced, if the user named one. Claude obtains these figures by passing the bond identifiers to the `bond_price` tool, as the plugin's `/analyze-bond-rv` command directs in its second step.